**Q: I'm a founder with no law degree. My understanding is that I keep all the features in the corporate-legal plugin but it won't just tell me to go ahead and sign. Have I got that right?**

Yes. The cold-start-interview skill in Anthropic's corporate-legal plugin tells Claude to explain to non-lawyers that every feature remains available: research, review, drafting and tracking. What changes is the framing, because outputs are presented as research for attorney review instead of verdicts. In place of "GREEN — sign it," you get "here's what I found and here are the questions to ask before you sign." The skill calls that more useful than a green light you can't be sure of. Claude is told to give this explanation once, not on every output.